A misspelled key in a message hash slipped past review at a ticketing company for concert venues. The Ruby team runs the Sorbet type checker and wants such mistakes caught before deployment. They considered writing their own wrapper structs, and they would prefer not to pull in another runtime gem.

No wrappers are needed. The Anthropic Ruby SDK ships comprehensive RBI definitions (Sorbet's type definition format) and has no dependency on sorbet-runtime. Typesafe request parameters come from classes such as `Anthropic::MessageParam`:

```ruby
anthropic = Anthropic::Client.new
anthropic.messages.create(
  max_tokens: 1024,
  messages: [Anthropic::MessageParam.new(role: "user", content: "Hello, Claude")],
  model: Anthropic::Model::CLAUDE_OPUS_5_6
)
```

The plain hash `{role: "user", content: "Hello, Claude"}` makes an equivalent request and continues to work. It is not typesafe, though, so the team switches to the class wherever it wants Sorbet's checking.